A knitting-pattern assistant starts chats on Claude Opus 5 with one system prompt, then continues on a newer Claude model with a different prompt and tool set. The developer has heard that per-model prompts break preserved thinking, yet these requests pass. Is something misconfigured?

Not necessarily. The Claude API's prefix check compares the current request with the conversation record in a thinking block's `signature`. Per-model `system` prompts or tool sets pass when the other model's blocks carry no conversation record, as observed with Claude Opus 5. A second case also escapes: a block that the current model cannot read is dropped by the model check, which runs first, and is never prefix-checked.

The pass depends on the pairing. When one model that runs the prefix check reads blocks from another that runs it, both need the same `system` and `tools`. Each model's own setup should stay unchanged across its turns.